# Template specification: an EKS pod that authenticates to the Claude API

**Scope.** This template covers Workload Identity Federation (WIF) through a Kubernetes projected service-account token. Kubernetes places an OIDC-compatible token in the pod and the Anthropic SDK reads the file, so STS is not called to obtain it. The approach takes two fewer AWS configuration steps than the STS path but applies only inside a pod. Adopters need `kubectl` access and a cluster with an IAM OIDC provider enabled.

```yaml
apiVersion: v1
kind: ServiceAccount
metadata:
  name: inference-worker
  namespace: inference
  annotations:
    eks.amazonaws.com/role-arn: arn:aws:iam::123456789012:role/inference-worker
```

```yaml
apiVersion: v1
kind: Pod
metadata:
  name: inference-worker
  namespace: inference
spec:
  serviceAccountName: inference-worker
  volumes:
    - name: anthropic-token
      projected:
        sources:
          - serviceAccountToken:
              audience: https://api.anthropic.com
              expirationSeconds: 600
              path: token
  containers:
    - name: app
      image: your-registry/inference-worker:latest
      env:
        - name: ANTHROPIC_IDENTITY_TOKEN_FILE
          value: /var/run/secrets/anthropic.com/token
        - name: ANTHROPIC_FEDERATION_RULE_ID
          value: fdrl_...
        - name: ANTHROPIC_ORGANIZATION_ID
          value: 00000000-0000-0000-0000-000000000000
        - name: ANTHROPIC_SERVICE_ACCOUNT_ID
          value: svac_...
        - name: ANTHROPIC_WORKSPACE_ID
          value: wrkspc_...
      volumeMounts:
        - name: anthropic-token
          mountPath: /var/run/secrets/anthropic.com
          readOnly: true
```

**Requirements.**

1. The `anthropic-token` volume projects a token for the audience `https://api.anthropic.com` with a 600-second expiration, and the container mounts it read-only.
2. `ANTHROPIC_IDENTITY_TOKEN_FILE` names that projected file, which combines the mount path with `path: token`.
3. The pod supplies the federation rule ID, the organization UUID and the Anthropic service account ID. `ANTHROPIC_WORKSPACE_ID` is mandatory whenever the rule covers multiple workspaces.
4. The token at `AWS_WEB_IDENTITY_TOKEN_FILE` stays out of the Anthropic exchange. The EKS pod identity webhook projects it automatically because of the role annotation. This IRSA (IAM roles for service accounts) token has `aud: sts.amazonaws.com` and exists for AWS role assumption and AWS API calls.